**Q: Can Claude work with data from two different ministries at once?**

Anthropic presents that as a government use case. Claude joins datasets across departments, shows where health and education outcomes overlap, and drafts briefs proposing interventions the departments can run together. The sample prompt on Anthropic's Claude for government page attaches district health reports and school enrollment data. It asks Claude to identify the ten districts where cervical cancer screening rates and secondary school attendance for girls are both below the national median, then to draft a brief for the Minister covering the overlap, likely causes, and three joint interventions the two ministries could run together.